# Decision Guide: Which MCP Authorization Approach Fits?

The Model Context Protocol (MCP) offers three routes to authorization: the framework in the core specification and two official extensions. The questions below lead to the recommended route.

**1. Is software acting with no user involved?**
Choose the OAuth Client Credentials extension. It is the recommendation for three scenarios:

- a background service or daemon that accesses an MCP server
- a CI/CD pipeline that calls MCP tools
- a server-to-server API integration

**2. Is access governed by an employer?**
Choose the Enterprise-Managed Authorization extension, which routes access through the organization's identity provider (IdP). It is the recommendation for two scenarios:

- enterprise employees who access MCP servers at work
- enforcement of an MCP access policy across a whole organization

**3. Is a user interactively approving access in the standard way?**
Use the core MCP specification. Standard interactive user authorization is already covered there, so no extension is needed.

**Check the client before committing.** A matching scenario does not guarantee that the extension is usable. Support for authorization extensions differs from one MCP client to another. OAuth Client Credentials and Enterprise-Managed Authorization both depend on the client explicitly supporting them, and neither is ever active by default.

As a quick exercise, consider three requests. A nightly daemon that reads from an MCP server maps to OAuth Client Credentials. A company that wants one access policy for all of its MCP servers maps to Enterprise-Managed Authorization. An individual connecting a client to a server and approving access in person stays with the core specification.